Taking one phone number off a Zoom Phone call queue and taking all of them off use the same granular OAuth scope. The partner-built Zoom plugin for Claude, whose reference maps Zoom API endpoints to scopes, lists `phone:delete:call_queue_number:admin` or `phone:delete:call_queue_number:master` for the call queue endpoints Unassign a phone number and Unassign all phone numbers. Putting numbers on a queue uses `phone:write:call_queue_number:admin` or `phone:write:call_queue_number:master`, listed for Assign numbers to a call queue.